# Incident walk-through: a deleted route that survived a Helm upgrade

An operator of a Claude Enterprise MCP tunnel on Kubernetes removed a route from the tunnel's Helm values and ran `helm upgrade` with `--reuse-values`. The rollout finished, yet the route was still in the deployment.

**Cause.** With `--reuse-values`, Helm can hold on to a route that was deleted. An upgrade of the tunnel should receive the whole `values.yaml` through `-f`.

**Fix.** The operator confirmed that the route was gone from `values.yaml` and upgraded again, with the chart version and digest recorded for the install:

```bash
helm upgrade mcp-tunnel \
  oci://us-docker.pkg.dev/anthropic-public-registry/charts/tunnel:<chart-version>@<chart-digest> \
  -n mcp-tunnel \
  -f values.yaml &&
  kubectl -n mcp-tunnel rollout status deployment/mcp-tunnel &&
  kubectl -n mcp-tunnel get pods -l app.kubernetes.io/component=gateway
```

The two `kubectl` commands follow every Kubernetes deployment of the tunnel, whether Helm, Argo CD or `kubectl apply` made it. The first follows the rollout, and the second lists the pods labeled `app.kubernetes.io/component=gateway`.

**Reading the pod list.** Two things must be true before the change counts as complete: none of the old pods remains, and every new pod is Ready, which for the tunnel means connected to Anthropic. New pods that fail to become Ready need attention right away. The old pods still running keep serving only until they restart, so a stalled rollout can't be left for later.

**Closing the incident.** With only new, Ready pods listed, the operator tested the tunnel with a tool call. That test follows any change, except one deployed as a step of another procedure, where that procedure's steps continue instead.